# One apply or two: comparing the exits from Terraform-managed Claude Tag

A Slack channel managed by an `anthropic_beta_claude_tag_slack_channel` resource can leave a Terraform configuration in two ways. Both go through the Claude Tag API, which configures Claude in Slack, is in beta, and serves Claude Enterprise organizations only.

| | Stop managing | Remove from Claude Tag |
|---|---|---|
| Runs of `terraform apply` | One | Two |
| Main edit | Replace resource blocks with `removed` blocks | Turn off protection, then delete the resource block |
| Channel afterward | Stays in Claude Tag | Deleted with its data, irreversibly |

**The single-apply exit.** The channel's `removed` block sets `destroy = false`. The detail most easily missed is Bundles. An `anthropic_beta_claude_tag_bundle_target` resource attaches a Claude Tag Bundle and detaches it when destroyed, so every one of them needs a separate `removed` block with `destroy = false` before the apply.

**The two-apply exit.** Deletion protection on the channel resource accounts for the extra run. The first apply prepares the channel:

```hcl
resource "anthropic_beta_claude_tag_slack_channel" "incidents" {
  slack = {
    workspace_id = "T01ABCD2EFG"
    channel_id   = "C0123456789"
  }

  deletion_protection = false

  settings = {
    enabled = false
    # keep the channel's other settings here
  }
}
```

`deletion_protection` is a top-level argument, while `enabled` belongs in `settings`. With a restricted compliance configuration, don't touch `enabled`, because removal works there while Claude is on.

Between the two runs, open the channel in claude.ai and export any transcripts you must keep. Terraform's view is incomplete: items such as the channel's list of plugins don't appear in it, yet the second apply deletes them along with the settings, sessions, and memory.